`tool_use` is the only stop reason at which to run tool calls from Claude Sonnet 5.6 under strict tool use, and `end_turn` is the only one at which to use a JSON output from structured outputs. Check the stop reason ahead of anything else in the response. Move to the latest version of your SDK as part of this update. Also retry 429 and 529 errors, because the Claude API can return them when it compiles a JSON output schema.